Sending requests from the Claude Platform `ant` CLI to another API host takes one setting, available in two forms. On an individual command, pass the `--base-url` flag. Through the environment, set `ANTHROPIC_BASE_URL`. When the latest `ant` release runs a command with `--profile` (which selects a named sign-in profile) and no piped key or token, the variable is disregarded while `--base-url` keeps working.